A plugin marketplace that shows as available but carries a configuration warning in a third-party (3P) Claude Desktop deployment may be missing its pin. Since v1.46388.1 (2026-09-04), that has been the result when an `auto_install` or `required` entry lacks a pinned commit SHA or, for a `url` source, lacks `manifestSha256`. Earlier versions dropped such an entry from the marketplace list altogether. The entries in question belong to the `allowedPluginMarketplaces` setting.